"Why doesn't it know the inspection date?" asks the developer of a building-permit assistant. An hour earlier he had fixed a rejected request by deleting a tool answer that carried that date, and now Claude has nothing to say about it.

When you drop or remove output from a Claude Messages API request to clear an async tools error, Claude doesn't receive it. That holds for a `tool_result` dropped because of `was sent after the call ended`, and for text, images or documents removed from beside `tool_reference` blocks to fix `cannot be mixed with other content`.

Sending the date again on the finished call won't work, since a call accepts no results after its final one. The route is a later tool call: a tool that reports the permit's status, for example, can return the inspection date as the result of a new call.